**Progress updates during a long single step**

Progress updates tell Claude Code how far along an MCP tool is, and a tool can send one each time it finishes part of its work. If one part takes several minutes, the tool should send them while it waits. This MCP Python SDK code, where `ctx` is the tool's `Context` parameter, reports every 30 seconds:

```python
import asyncio

# Inside install_on_tablets:
await start_install(version)  # start the installation
seconds = 0
while not await install_finished():  # check whether it's done
    await asyncio.sleep(30)  # wait 30 seconds
    seconds += 30
    await ctx.report_progress(seconds)  # send a progress update
```

Set a maximum wait time as well. Without one, work that never finishes keeps the updates coming, and Claude Code could wait for hours.